A law student who has spent a summer proofreading long agreements wonders why nobody automated that drudgery years ago. Scott Stevenson, CEO and co-founder of Spellbook, has an answer. Before large language models, he said, "Lawyers would be reviewing 50-page contracts in Microsoft Word, reading every line to find issues and mistakes, manually editing, copying and pasting between agreements." In his view the task suits machines better than people: "AI is really good at issue spotting, and humans are not very good at it." Stevenson ties the timing to the technology, saying these APIs are incredibly good at dealing with free-form text and that "No one could have built this before large language models." Spellbook's contract agents run on Claude, and these are Stevenson's claims about why the product became possible.